On-call engineer Rashid wants one yes-or-no light on his dashboard that tells him whether the component starting Claude Code runners is reaching Anthropic right now. So far he has been tailing logs by hand.

For a Claude Code self-hosted environment, in public beta on Team and Enterprise plans, the signal is the Prometheus series `claude_code_self_hosted_orchestrator_connected`. The orchestrator, the optional process that starts runners as cloud sessions queue, reports `1` when its most recent poll succeeded. The value drops to `0` after any failed poll, whatever kind of failure it was, so a timeout and a `429` look the same here.

A starting-point alert rule, with thresholds to tune for the fleet:

```yaml
- alert: ClaudeOrchestratorDisconnected
  expr: claude_code_self_hosted_orchestrator_connected == 0
  for: 2m
  labels: {severity: critical}
```